**Typical advisor output versus hard-reasoning output**

Lighter workloads typically draw 1,400 to 1,800 tokens from an advisor model, while Anthropic's hard reasoning benchmark drew about 4,200 to 5,900 with no cap. That gap is why the benchmark's token counts should not be treated as the norm; they indicate the proportion saved by capping. With 40 samples per configuration, accuracy gaps between caps could not be separated from noise. Test on your own tasks before settling on `max_tokens` for Claude Platform's beta advisor tool, `advisor_20260301`.